Reviewing proxy logs for MCP traffic, an administrator sees a header value that looks scrambled and assumes its contents are hidden from anyone reading the logs:

```
Mcp-Param-Region: =?base64?IGV1?=
```

The assumption is wrong. SEP-2243, an MCP proposal for the Streamable HTTP transport (created 2026-02-04, now Final), warns that Base64 provides no confidentiality: it is merely an encoding, not encryption. Here `IGV1` decodes to `" eu"`. The `=?base64?{value}?=` wrapper exists so that an `Mcp-Param-{Name}` header, which mirrors a tool parameter, can carry values that are unsafe as plain ASCII, such as this one with a leading space.

Wrapped values are still visible to load balancers, proxies and logging systems. Server developers SHOULD NOT mark passwords, API keys, tokens or PII with `x-mcp-header`, the schema extension that triggers mirroring. Authoritative requirements are in the current MCP specification.